**Example expressions for `CronCreate` in Claude Code**

`CronCreate` is the tool Claude uses to schedule a task within a Claude Code session, and it reads 5-field cron expressions like these. "Local" means the time zone of the machine or container running Claude Code.

| Expression | Meaning |
| :- | :- |
| `*/5 * * * *` | Every 5 minutes |
| `0 * * * *` | Every hour on the hour |
| `7 * * * *` | Every hour at 7 minutes past |
| `0 9 * * *` | Every day at 9am local |
| `0 9 * * 1-5` | Weekdays at 9am local |
| `30 14 15 3 *` | March 15 at 2:30pm local |